To add a user message in Ruby while the Claude API's beta tool runner keeps managing the history, step the runner with `next_message` and call `feed_messages` between steps. That placement is not a takeover. The same call shifts responsibility for the history to your code when it is made from within an iteration block, and so does assigning a new value to `runner.params[:messages]` there. The iteration blocks in question are the ones passed to `each_message` and `each_streaming`.

```ruby
message = runner.next_message
runner.feed_messages({role: "user", content: "What about Cairo?"}) # no takeover
runner.run_until_finished
```